Kofi is making a remote quiz game. When the quizmaster advances to the next question, a player's app should receive a signal that Kofi's own code interprets.

The Zoom Video SDK for Linux has a Command Channel (`IZoomVideoSDKCmdChannel`) for this kind of traffic. The singleton-hierarchy guide in the partner-built Zoom plugin (anthropics/knowledge-work-plugins) states its purpose as "Custom command messaging between participants." The sending side gets the channel from the SDK singleton, `video_sdk_obj`, by calling `getCmdChannel()`, and then calls `sendCommand(user, data)`:

```cpp
IZoomVideoSDKCmdChannel* cmd = video_sdk_obj->getCmdChannel();
cmd->sendCommand(user, "custom-command-data");
```

The first argument is the user who should get the command, and the second is the command data, which Kofi replaces with his own string. On the player's side, the app receives commands by implementing `onCommandReceived()` in the delegate, the object that holds its event callbacks.